For a gift shop's back-office tool, a developer saves Claude's reasoning to a notes file and pastes it into the next prompt so that follow-ups have context. The notes file is unnecessary on the Claude API. One shared `messages` list already holds the earlier thinking, so a second question is a second call to the same loop. In this Python sketch, `get_record` is a tool definition and `RECORDS` is a dictionary of product and supplier records.

```python
messages = []

def ask(question):
    messages.append({"role": "user", "content": question})
    while True:
        response = client.messages.create(
            model="claude-opus-5-6",
            max_tokens=16000,
            thinking={"type": "adaptive", "display": "summarized"},
            tools=[get_record],
            messages=messages,
        )
        messages.append({"role": "assistant", "content": response.content})
        if response.stop_reason != "tool_use":
            break
        messages.append({"role": "user", "content": [
            {
                "type": "tool_result",
                "tool_use_id": block.id,
                "content": RECORDS.get(str(block.input["id"]), "Not found"),
            }
            for block in response.content
            if block.type == "tool_use"
        ]})

ask("Will product MUG-7 sell out before a reorder lands?")
ask("How about MUG-9? Can both share one order?")
```

The second call requires no other change, provided that `messages` lives outside `ask()` and is never edited.